After a merger, two ski-resort concierge bots must become one. The first runs on Amazon Bedrock and the second on Microsoft Foundry (hosted on Azure). Both need week-long guest conversations condensed with the latest reasoning intact. Seeing four supported models on each side, an engineer assumes the lists match.

They overlap on three. For compaction and preserved thinking, the Messages API beta in which thinking blocks remain valid in turns kept after an API-written summary, both platforms list Claude Opus 5.5, Claude Sonnet 5.5 and Claude Haiku 5.5. The fourth slot differs: Amazon Bedrock has Claude Fable 5.1, and Azure-hosted Foundry has Claude Sonnet 5.6. A merged bot that must use one model on both platforms should choose from the shared three and send the `compact-2026-09-04` beta header.